**Starting a Managed Agents session and its first turn in a single call**

Creating a Claude Managed Agents session and then sending the first message takes two requests. To collapse them into one, supply the opening `user.message` at creation time through the `initial_events` parameter of the Python SDK's beta method `client.beta.sessions.create`. The session comes back with work under way; in the Claude Cookbook example its status printed as `running`.

```python
first = {"type": "user.message",
         "content": [{"type": "text", "text": "Report the latest acme-billing version."}]}
session = client.beta.sessions.create(
    agent=agent.id,
    environment_id=environment.id,
    title="OTel cookbook demo",
    initial_events=[first],
    betas=BETAS,
)
print(session.id, session.status)
```

`BETAS` is the application's own set of beta values.